Kodif CEO Chyngyz Dzhumanazarov made a prediction in Anthropic's case study of his customer support automation company: "In the next few years, AI agents will handle most support work, with humans shifting to an oversight role managing these systems." He also stated Kodif's intention toward the people in those roles, saying, "We don't want to eliminate customer service jobs—we want to elevate them." Kodif powers its agents with Claude in Amazon Bedrock.